Which organization hosts the later setup steps for offering Enterprise Frontier Safeguards (EFS) on Claude Platform can change partway through. If another organization for customer use gets created or linked by the Verification Portal, the rest of the work moves there. An organization processing protected health information (PHI) doesn't get EFS, so a company left with only such an organization by the portal should halt and consult its account team.